Setting `ANTHROPIC_API_KEY` on a worker host in self-hosted Claude Managed Agents (beta) exposes an organization-scoped credential to the agent's tool calls, so leave it off that machine. The organization API key belongs in your monitoring or operations tooling, outside the worker host. From there, use it to call the queue statistics and stop endpoints. Those two endpoints also accept the environment key, but the organization API key from an external location is the recommended way to call them.